Before reading, creating or updating ClickFunnels records for a user, Claude first explores a category to learn what is available in it. This explore-then-act sequence is known as a discovery-based design. It is the approach taken by the ClickFunnels connector, the Claude marketplace entry that links Claude to a user's ClickFunnels account.